A security director counts heads: 24 testers and supervisors, two new hires arriving next month, and six automated jobs that call the model. She also has a sales manager who is curious and wants a login. Her company holds a grant in Anthropic's Cyber Verification Program.

Under both Red Team Access and Specialized Access, the Granted Workspace (the workspace covered by the grant) is limited to 25 Approved Users, and each must personally perform or directly supervise the work for which the grant was approved. The sales manager does neither, so he does not qualify. The six jobs run under workload identities, which do not count toward the 25. The two hires would bring the total to 26, so the director requests an additional Approved User seat in writing. An email is sufficient.